**Timeline: From Authorization Code to Zoom API Call**

The example code in the Authorization Patterns reference of the Zoom plugin for Claude spans two moments in a developer's backend: the OAuth callback, and each later request to a protected route.

**At the callback: the exchange.** `handleOAuthCallback(code)` trades an authorization code for tokens with a POST to `https://zoom.us/oauth/token`. The client ID is sent as the auth username and the client secret as the password.

```javascript
const response = await axios.post('https://zoom.us/oauth/token', null, {
  params: {
    grant_type: 'authorization_code',
    code: code,
    redirect_uri: REDIRECT_URI
  },
  auth: {
    username: CLIENT_ID,
    password: CLIENT_SECRET
  }
});
```

**Right after the exchange: storage.** The callback takes `access_token`, `refresh_token`, `scope` and `expires_in` out of the response. It saves the access token, the refresh token and the scope, which is kept for permission checks later on. The expiry is stored as a timestamp calculated with `Date.now() + (expires_in * 1000)`.

**On a later request: validation.** The reference lays out four ordered steps. The backend checks that the token is valid, then validates the required scopes, then checks resource permissions, and finally executes the operation.

**When the scope check passes: hand-off.** The example `requireScopes` middleware compares a route's required scopes with those of the token. If all are present, it makes its findings available to downstream code and passes control onward:

```javascript
req.zoomToken = tokenInfo;
req.zoomScopes = tokenScopes;
next();
```

`req.zoomToken` holds the token info, and `req.zoomScopes` holds the list of scopes.